A client service lead returns from lunch to a long Slack discussion about an upcoming household review. Several tasks are buried in it, and one or two points probably need an advisor to weigh in.

Claude Tag, which Anthropic lists as a beta on its Claude for Financial Advisors page, works in that setting. She tags @Claude in any Slack thread, and it picks up the team's context. She can ask it to pull details before a review, turn the thread into follow-up tasks, or flag what needs an advisor's call in a channel.

Everyone sees the answer, so the reply is shared with the team and not delivered to her alone. Admins decide which tools it can reach, so what it can pull depends on their choices.